### Haiku can't do adaptive thinking, can it?

*I assumed it was left out. While you're at it, give me the IDs for an allowlist.*

`claude-haiku-5-5` supports it. Adaptive thinking, where Claude determines per request whether to think and for how long, works on these models:

- **Haiku:** `claude-haiku-5-5`
- **Sonnet:** `claude-sonnet-5-6`, `claude-sonnet-5-5`, `claude-sonnet-5`, `claude-sonnet-4-6`
- **Opus:** `claude-opus-5-6`, `claude-opus-5-5`, `claude-opus-5`, `claude-opus-4-8`, `claude-opus-4-7`, `claude-opus-4-6`
- **Fable:** `claude-fable-5-2`, `claude-fable-5-1`, `claude-fable-5`
- **Mythos:** `claude-mythos-5-2`, `claude-mythos-5-1`, `claude-mythos-5`, `claude-mythos-preview`

That makes 18 IDs. Some models think by default and others only when asked, but setting `thinking` to `{"type": "adaptive"}` in the Messages API request works for both kinds.